**Q: Can Cowork task telemetry go out over gRPC? We run Claude Desktop as a third-party deployment.**

It can, under two conditions. Claude Desktop v1.20186.0 (2026-07-09) added support in third-party (3P) deployments for exporting Cowork task telemetry with this setting:

```
otlpProtocol: grpc
```

The first condition is the platform: the release named macOS and Linux. The second is the network setup: the support applies when no network proxy is configured. Windows computers, and computers that have a network proxy configured, fall outside what that release added, so check both points for your fleet before you choose gRPC for Cowork task telemetry.